**Is it correct that a Delight.ai customer's own QA team still signs off before an agent ships, even with automated testing?**

Correct. Clara Park, a software engineer on Sendbird's AI/ML team, described two steps. First comes Delight.ai's regression testing tool, which the team built with Claude Code. An engineer gives it a user persona and a scenario to test, and the tool automatically generates conversations and runs them at scale. Delight.ai uses it to validate every customer's AI support agent before the agent goes into production. After that validation, the customer's own QA team runs through it and gives Delight.ai the go-ahead to ship.